**We're not switching languages, only moving our app to a newer version of the same technology. Does the code-modernization plugin cover that case?**

It does, through the `modernize-uplift` command, which the code-modernization plugin for Claude Code provides for same-stack version moves. The command catalogs what changes between the two versions of the technology and records a measured baseline. It then migrates a single pilot unit, and the remaining units are migrated afterward by playbook. The command shipped in version 1.0.0 of the plugin, which lives in the anthropics/claude-plugins-official repository.